**Odd `^0.61` pin in an inherited PHP project**

*I took over a service that calls a pre-4.7 Claude model on Amazon Bedrock. The previous owner locked `anthropic-ai/sdk` at `^0.61`. Looks like neglect to me. Can I drop the constraint?*

Keep it for as long as the service uses that model. Starting with version 1.0.0, the Anthropic PHP SDK sends API version `2026-10-21` with its requests, and Bedrock accepts that version only for Claude 4.7 and later. An app that calls an older model on Bedrock therefore has to remain on the 0.x line, which is what this command installs:

```bash
composer require "anthropic-ai/sdk:^0.61"
```

Once the service calls Claude 4.7 or a later model on Bedrock, the API version sent by SDK 1.0.0 and later is accepted and this reason for the pin goes away.